"We're on AWS" is all the ticket says. A contractor has been asked to cut the cost of resending refused requests in a sports-statistics Q&A bot, whose season data sits in a long cached prompt, and has to pick a beta header.

The fix is fallback credit, in beta on the Messages API: the retry on another model carries the refusal's `fallback_credit_token`, so content that the first model read from its cache is billed at the read price. The header choice depends on which AWS offering the bot calls.

| Offering | Beta header options |
| --- | --- |
| Claude Platform on AWS | `fallback-credit-2026-07-01`, `server-side-fallback-2026-07-01`, `fallback-credit-2026-06-01` or `server-side-fallback-2026-06-01` |
| Amazon Bedrock, Amazon Bedrock (bedrock-runtime) | `fallback-credit-2026-07-01` or `fallback-credit-2026-06-01` |

Either `fallback-credit` header fits all three offerings, sent on the first request and on the retry. On Amazon Bedrock, the token is bound to the caller identity, since there are no workspaces.